New credentials keep appearing in the default workspace of a real-estate listing company, even though its description writer and its inquiry responder each have a dedicated workspace. The organization admin has been finding them by hand.

The Security page in the Claude Console (`platform.claude.com/settings/security`) lets an organization admin turn off the creation of Developer API keys. It has two settings with different reach:

* **Allow creating new API keys** controls the whole organization.
* **Allow creating new API keys in default workspace** controls only keys scoped to the default workspace.

Here the second setting fits. Turning it off stops new keys scoped to the default workspace and doesn't affect key creation for the two project workspaces. The first setting is the one to turn off when nobody in the organization should create keys.